**Q: Ever since I customized the scopes for our gateway SSO, Claude Desktop users get asked to sign in again roughly every hour. What did I break?**

Most likely your `scopes` value in `inferenceGatewayOidc` is missing `offline_access`. Claude Desktop needs that scope on the authorization request to refresh tokens silently.

When `scopes` is unset, the default `openid profile email offline_access` covers it. Once you set `scopes` explicitly while `bearerTokenType` is `"id_token"`, which is the default, Claude Desktop does not add `offline_access` for you. Users are then prompted to sign in each time the ID token expires, commonly after about one hour.

To restore silent refresh, put `offline_access` in your `scopes` value, or unset `scopes` to return to the default.